Moving a Claude Mythos 5.2 workload from the Claude API to Amazon Bedrock (bedrock-runtime) means changing the model identifier. A verified organization calling the model through Bedrock uses:

```text
global.anthropic.claude-mythos-5-2
```

A move to Microsoft Foundry leaves the identifier unchanged, and so does a move to Claude Models on Google Cloud, whether the Google managed or the Anthropic managed offering. Those three platforms share the Claude API's shorter ID:

```text
claude-mythos-5-2
```